**Parsing Claude API file metadata: are the dates Unix epoch integers, and is `scope` just a string?**

Neither assumption matches the example response of Get File Metadata (`GET /v1/files/{file_id}`, in the beta files part of the Claude API reference). There, `created_at` and `expires_at` are timestamp strings in the form `2025-04-15T18:37:24.100435Z`. The `scope` field is a nested object with two members, an `id` and a `type`, and the example's `type` is `"session"`. The relevant part of the response:

```json
{
  "created_at": "2025-04-15T18:37:24.100435Z",
  "expires_at": "2025-05-15T18:37:24.100435Z",
  "scope": {
    "id": "id",
    "type": "session"
  }
}
```

Your parser should read both dates as strings with fractional seconds and treat `scope` as an object.